**I'm an in-house lawyer and saw something called Lloyd in the Claude marketplace. What is it, and can anyone use it?**

Lloyd is a plugin made by The L Suite and listed in the Claude marketplace. Its purpose is to provide in-house counsel insights, and its tagline reads "Inhouse counsel insights for members of The L Suite." It isn't open to anyone who finds it, though. The L Suite marks the plugin "Members Only," so working as in-house counsel is not the stated condition for access. Membership in The L Suite is.